The scope of ramp limits on the Claude API has three parts. These caps on the growth of an organization's token usage can apply to any model. They count input tokens and output tokens separately. Fast mode usage (requests sent with `speed: "fast"`) also has ramp limits of its own, kept apart from the ramp limits for standard-speed usage of the same model.